A recipe app needs a nightly job that uploads cookbooks, counts tokens, and submits a batch of tagging requests. The developer wonders whether so many different actions call for the highest level of access.

They don't. In Claude Models on Google Cloud (Anthropic managed), the Anthropic-run Claude API reached through a Google Cloud project, the IAM role `roles/claude.user` (display name Claude User) covers the whole job. It allows everything that the read-only `roles/claude.viewer` role allows, and it adds creating and changing workspace resources. That includes sending messages and counting tokens. It also includes managing batches, files, skills, and Claude Managed Agents resources.

The developer grants `roles/claude.user` on the project to the identity that runs the nightly job. The higher role, `roles/claude.admin`, adds permissions checked on the Anthropic organization, which uploading files and submitting batches don't need.